Giving webinar attendees 1080p video in the Zoom Meeting SDK for Web takes SDK 2.9.0 or later and a flag set during initialization. A second flag turns on 720p, and from SDK 2.8.0 onward its default is true. Both go into the `client.init()` call:

```javascript
await client.init({
  zoomAppRoot: document.getElementById('meetingSDKElement'),
  language: 'en-US',
  // Enable 720p (default true for SDK >= 2.8.0)
  enableHD: true,
  // Enable 1080p for webinar attendees (SDK >= 2.9.0)
  enableFullHD: true,
});
```

The Zoom plugin for Claude names them `enableFullHD` (1080p) and `enableHD` (720p).